**When the agent leaves out the `<plan>` tags**

Untagged output can still count as a plan, provided there is enough of it. In the September 2025 Claude Cookbook chief of staff notebook (Python, Claude Agent SDK, `permission_mode="plan"` for planning without execution), text wrapped in `<plan>` XML tags is tried first. Without a usable tagged block, stripped raw text of more than 500 characters is taken whole, while a 300-character reply yields `(None, None)`. The 500 is the default of the `min_fallback_length` parameter, shared by `extract_plan_from_messages`, `extract_plan_from_claude_dir` and `extract_plan_from_write_tool`, whose fallback check looks like this:

```python
if content and len(content.strip()) > min_fallback_length:
    return content.strip(), "Write tool capture (no XML tags)"
```